A custom role in a Claude Enterprise organization can't give anyone a feature that has been switched off for the whole organization. Roles decide which members get a feature only after it has been turned on organization-wide. The control that does this belongs to Owners and Primary Owners and is called the organization-level setting, the main switch that sits above custom roles.